A Claude Code session can finish without reporting any retention cleanup to your OpenTelemetry backend, for two known reasons. First, a cleanup sweep in any session on that machine within the previous 24 hours pushes the next sweep back by 10 minutes or more, and shorter sessions exit before it starts. Second, `claude -p` combined with `--bare` never runs the sweep. Finding nothing to delete is not a reason: an empty run is still logged. The sweep is a background task limited to one run per session, and its event is `claude_code.retention_sweep` (v2.1.227 or later).